An instructional designer, Beatriz, used AI while building an onboarding module and wants to tell learners so honestly. She has never seen such a disclosure written out and would like a real one to study.

The Claude Academy course "AI Fluency: Framework and foundations" carries one, titled an AI diligence statement. It discloses that Claude 3.7 from Anthropic assisted one or more of the human authors with structural development, resource and exercise design, and content drafting, critiquing, editing and rewriting. It then sets out the human role. The authors validated, edited, and curated all AI-generated and co-created content, made all final decisions about content and approach, and maintain responsibility for the content. Beatriz can follow the same pattern in her module by naming the model, listing what it helped with, and stating what she checked and decided.